**Q: What stop timeout should I give the Claude Code self-hosted runner orchestrator? All defaults, running on Kubernetes.**

Use 85 seconds, paired with `--shutdown-drain-sec 70`. The orchestrator is the process that runs your `spawn-runner` hook to start on-demand runners, and the flag gives running hooks up to 70 seconds to finish after `SIGTERM`.

```bash
claude self-hosted-runner orchestrator \
  --environment-secret-file /etc/claude/environment-secret \
  --hooks-dir /etc/claude/hooks \
  --shutdown-drain-sec 70
```

On Kubernetes, set `terminationGracePeriodSeconds: 85`. Under systemd, the equivalent is `TimeoutStopSec=85`. These figures hold at default settings, so scale both if you changed `--hook-timeout`. The flag requires Claude Code v2.1.299 or later; older versions exit at startup with `error: unknown flag --shutdown-drain-sec`. Self-hosted environments are in public beta on Team and Enterprise plans.